**I'm new to the Activity Feed. When something in Claude Tag is edited, does the event tell me which field changed, or only that an edit happened?**

Three event types name the changed parts in a list called `updated_fields`:

| Event | What it covers |
| --- | --- |
| `ccr_agent_updated` | Settings of a Slack channel or workspace |
| `ccr_agent_proxy_profile_updated` | A Bundle's instructions, repositories, or plugins |
| `ccr_agent_proxy_credential_updated` | A credential |

The names can differ from the API's: `allowed_hosts` on a credential shows up as `host_constraint`, for example. On the credential event, the list is empty if your organization uses a customer-managed encryption key or couldn't be checked for one. The Claude Tag API is in beta and open to Claude Enterprise organizations only.